Members of the Function lab testing service who want to securely view lab test results, ask health questions, or get nutrition plans can find an entry for this on the Claude marketplace. The entry sums itself up in one line: "Lab test insights, health answers, nutrition plans." It can be added to Claude from its page at claude.com/marketplace/plugins/function, where it appears under the name Function Health.